# Following the RNA Counts: A Sequence Through the MultiVI Workflow

The scvi-tools skill in Anthropic's bio-research plugin includes a reference for MultiVI, a model that analyzes RNA-seq and ATAC-seq from the same cells. This sequence tracks the RNA half of the data from loading to training.

**Loading.** The workflow imports `scvi`, `scanpy` as `sc`, `mudata` as `md` and `numpy` as `np`. MuData is the recommended format, and `md.read("multiome.h5mu")` returns an object with two AnnData members. RNA counts are at `mdata.mod['rna']`, and ATAC counts are at `mdata.mod['atac']`.

**Filtering.** A copy of the RNA member is filtered by cell with `min_genes=200` and by gene with `min_cells=3`. The counts are then saved in a layer.

```python
adata_rna = mdata.mod['rna'].copy()
sc.pp.filter_cells(adata_rna, min_genes=200)
sc.pp.filter_genes(adata_rna, min_cells=3)
adata_rna.layers["counts"] = adata_rna.X.copy()
```

**Gene selection.** The `seurat_v3` flavor picks 4,000 highly variable genes (HVGs) from the counts layer, and the object is cut down to them. The `batch_key` argument applies if there are multiple batches.

```python
sc.pp.highly_variable_genes(
    adata_rna,
    n_top_genes=4000,
    flavor="seurat_v3",
    layer="counts",
    batch_key="batch"  # If multiple batches
)
adata_rna = adata_rna[:, adata_rna.var['highly_variable']].copy()
```

**Training.** Once the RNA has been recombined with the prepared ATAC data in a new `mdata` and registered, the model is created with `scvi.model.MULTIVI(mdata, n_latent=20, n_layers_encoder=2, n_layers_decoder=2)`. The call to `model.train` sets `max_epochs=300`, `early_stopping=True`, `early_stopping_patience=10` and `batch_size=128`.

**Checking.** Running `model.history['elbo_train'].plot()` shows how training went.